**Checking which design a VS Code window shows for Claude Code**

To find out whether a given VS Code window is using the New Look design of the Claude Code extension, which affects the chat panel and the sessions list, go to the prompt box in that window and type a `/` character. Read through the entries that come up. The window has New Look on if one of them reads **Turn off new look**.